**How long does voice dictation stay on in Claude Code for VS Code? Mine sometimes ends without my touching anything.**

Since Claude Code 2.1.332, voice dictation in VS Code stops by itself after 60 seconds without recognized speech or after 10 minutes. Those limits were raised from 15 seconds and 2 minutes, so the microphone can stay on longer than before. Version 2.1.332 also made dictation in VS Code stop in two further cases: when the microphone stops sending audio, and when the panel stays hidden. In both of those cases it says why it stopped.